**My MCP client looks up incoming resource updates by exact match against the URIs it subscribed to, and sometimes the lookup fails. Is the server misbehaving?**

Not necessarily, because the Model Context Protocol (MCP) 2026-07-28 specification allows a different URI. The params of `notifications/resources/updated` have the type `ResourceUpdatedNotificationParams`, with two fields. `uri` is a required string holding the URI of the resource that was updated, and `_meta` is an optional `NotificationMetaObject`.

The reported `uri` might be a sub-resource of the resource your client actually subscribed to, so exact equality with your subscription list is not guaranteed. Your handler should allow for that case. A minimal params object looks like this:

```json
{
  "uri": "file:///project/src/main.rs"
}
```